Odd tokens such as `"\u0001S:<key>"` turn up when a developer inspects the HTML eval report for a bicycle repair assistant built on Claude. They sit where a long maintenance manual excerpt should be, and she suspects corruption.

The report is intact. The hillclimb eval report deduplicates text in the data embedded in `report.html` through `strtab`, a map from keys to strings. Any string of 1 KB or more that repeats across transcripts is stored there once, and each occurrence becomes a reference of the form `"\u0001S:<key>"`. The script `hc-adapt.js` resolves those references at load.

```ts
strtab?: { [key]: string }
```

Her manual excerpt repeats in many transcripts, so it qualifies. `strtab` exists only in the `report.html` embed and never in `state.json`, so a tool that parses `state.json` has no such table to handle.